**Q: Halfway through a research task, Claude's reply came back with a stop reason I've never seen, something about pausing. Did my request fail?**

Nothing failed. That value is `stop_reason: "pause_turn"`, and it can appear when a Claude API request includes server-side tools such as code execution or web search. Those tools run on Anthropic's infrastructure rather than in your code, so the API drives its own sampling loop on the server while it handles your request. The loop has an iteration limit. When the limit is reached, the API returns the response it has and marks it `pause_turn`. The turn is unfinished and can be resumed: add that response to `messages` unchanged as an assistant message and send another request.